After moving to a Mac, a developer presses Option+P in the Claude Code CLI to switch models, and nothing happens. Option+Enter, which should add a newline, is equally unresponsive. He suspects a broken installation.

The cause is the terminal. Some Claude Code shortcuts use the Option key, and on macOS most terminals do not send Option as a modifier by default. The shortcuts do nothing until he enables that behavior.

The setting is usually labeled "Use Option as Meta Key". Meta is the historical Unix name for the key now labeled Option or Alt. Where it lives depends on the terminal. He uses Ghostty, so he looks in the terminal's configuration file for an Option-as-Alt or Option-as-Meta setting; the same advice applies to Kitty and other terminals. Apple Terminal, iTerm2, and VS Code each have their own setting for it.